**Is it true that Solvely wants to be free someday?**

Yes, as an eventual goal. Anthropic's case study of Solvely.ai, the Claude-powered learning platform, says the startup plans to expand its platform globally as Claude advances and becomes more affordable. The aim, which the case study calls ambitious, is to eventually offer the platform free to users worldwide. The plan follows from Solvely's vision that education should be a right, not a privilege, available to everyone regardless of circumstances.